**Customer waiting on a Claude-powered lookup. Who enforces a time limit, and does Claude notice it?**

Your application's code enforces it, and Claude doesn't notice. With a person waiting, seconds are the unit to limit, and the hard limit for seconds is a task timeout. It is a stop: it is applied from outside the model, which can't see it. The visible counterpart is the elapsed time shown to the model, a signal that Claude can pace itself to but that nothing enforces. Use the two together on the Claude API, because the timeout alone ends the task with no answer. Check the target model before showing the clock, as some Claude models read harness text inside or straight after a tool result as a possible prompt injection.